"Next, I'll …" and "Shall I apply this?" are two ways Claude Fable 5.1 sometimes ends a turn early: the first describes a step in place of doing it, and the second seeks permission the request already gave. In pair programming and similar human-in-the-loop work this fits, since a user can answer "continue" or "go ahead." On complex asynchronous workloads the same pauses leave the model's long-horizon capability underused, so the prompt should nudge the model to complete the work before ending its turn.